An administrator at a chain of bike shops, Hollis, keeps a spreadsheet that matches cryptic credential IDs to readable names and notes on which environment each one serves. He wonders whether that information can be read from the stored record itself.

The Claude API's beta Retrieve a Credential endpoint, `GET /v1/vaults/{vault_id}/credentials/{credential_id}`, shows both kinds of detail in its example response. The vault credential carries a `metadata` object with a key-value pair and a `display_name` string:

```json
{
  "metadata": {
    "environment": "production"
  },
  "display_name": "Example credential"
}
```

This excerpt is part of a larger `BetaManagedAgentsCredential` object. In it, the metadata key `environment` has the value `"production"`, and the display name is `"Example credential"`. Hollis can retrieve a credential and check those two fields against his spreadsheet. Sensitive fields stay out of the response.